Hostname validation for claude.ai MCP connectors rejects a server whose hostname resolves to any of the following:

- a private address in `10.0.0.0/8`, `172.16.0.0/12`, or `192.168.0.0/16`
- a carrier-grade NAT address in `100.64.0.0/10`
- a loopback or link-local address
- a mix of public and non-public addresses

The rule behind the list is that every address returned for the hostname must be globally routable. A rejected connection is reported as "Couldn't reach the MCP server."